Handover notes at a veterinary-supplies wholesaler say "certificate fine, 75 days left, auto-refresh confirmed." The developer taking over Claude's link to the warehouse server asks what was actually confirmed.

Only the date was. In an MCP tunnel install for Claude Enterprise that uses a setup token or your own certificate authority (CA), the daily renewal signs a new server certificate when 30 days or less remain. A date 75 days out therefore doesn't prove that renewal works, and the check has to be repeated when that date is under 30 days away.

While renewal works, the expiry date stays about 30 days away or more. A closer date, or one that has passed, points to a server certificate that expired or didn't renew. Each install of the tunnel stack gets this check separately, so the wholesaler's second install needs its own reading.